Logging the moment at which a Claude Managed Agents agent was archived needs no extra request in Ruby, because the archiving call itself hands back an object carrying `archived_at`. That timestamp responds to `.iso8601` for formatting. The call is `client.beta.agents.archive`, part of the SDK's beta namespace, and it is given the agent's ID.

```ruby
result = client.beta.agents.archive(agent.id)
archived_time = result.archived_at.iso8601
puts archived_time
```